An astronomy club's nightly batch job has Claude caption telescope images, closes its Claude client, and then uploads a gallery using the thread pool it lent to that client. The upload never starts, and the last few captions are sometimes missing.

Two rules of the Anthropic Java SDK are being broken. The pool was passed to `completionExecutor`, the builder method that sets where async requests start and callbacks run. If that executor is an `ExecutorService`, closing the client shuts it down. It should therefore belong to that client only, shared with neither other clients nor the rest of the application, so the upload needs a pool of its own.

The missing captions come from closing too early. A call still in progress when the client closes can fail with `RejectedExecutionException`. The job should collect each `CompletableFuture`, wait until all have finished, and close the client afterward.